**Q: I heard there's a Claude plugin that writes music notation and then actually plays it back. Is that right, or does it only produce the notes as text?**

What you heard is right. The plugin is called Play Sheet Music, and it is listed in the Claude marketplace on claude.com. With it, you can ask Claude to generate some sheet music and also to play it for you, and the result comes with a visual component, so it goes beyond notes written out as plain text. The listing describes the plugin in one sentence: "Ask Claude to generate and play some sheet music for you with a visual component." Its page is at https://claude.com/marketplace/plugins/play-sheet-music and carries an "Add to Claude" link.